**How Claude Tag calls AWS without holding the role's credentials**

The sandbox Claude works in never holds the temporary credentials of a connected IAM role. Claude sends requests using the AWS CLI, an AWS SDK, or plain `curl`, and the signature is added later, as each request reaches the network boundary. The tool choices match those of a stored-key AWS SigV4 credential. Some tools fail through an AWS role connection, with Docker against Amazon ECR as an example. The part of Claude Tag that does this signing is called Agent Proxy.